A literacy coach is helping a colleague adapt two lessons for students who are working below grade level. One lesson asks students to write an argument, and the other asks them to read a story. She doubts that the same kind of support suits both.

The `k12-lesson-differentiation` skill, from Anthropic's anthropics/k12-teacher-skills repository, makes the same distinction. CCSS English Language Arts standards fall into five strands: Reading Literature (RL), Reading Informational (RI), Writing (W), Speaking and Listening (SL), and Language (L). The skill tells Claude to identify which strand the standard belongs to before it calls the Learning Commons Knowledge Graph, the connector that supplies academic standards.

The order matters because the strand shapes how the lesson is differentiated. The skill's own example is that a below-tier scaffold for a writing standard looks different than one for a reading standard.